Request a 24-hour token for Claude Platform on AWS and it will last 12 hours at most, or less if the AWS credentials behind it expire sooner. The cap is the lesser of the requested duration, the credentials' expiry and 12 hours, and 12 hours is also the default. Such a token travels in the header `Authorization: Bearer <token>` and is called a short-term API key. It is produced from credentials found through the standard AWS provider chain by the token-generator libraries that AWS publishes for Java, JavaScript and Python.